**Choosing exactly which part of a Claude prompt is cached**

A developer who wants to decide precisely what the Claude API caches marks particular content blocks with `cache_control`. Claude Platform calls this block-level approach explicit cache breakpoints. The position of the field distinguishes the two styles of prompt caching: attached to individual blocks, it gives the developer direct control over the cached content, and set once at the top level of the request, it selects automatic caching instead.